**`query()` parameters in the TypeScript Agent SDK**

`query()` is the primary function of the TypeScript Agent SDK (`@anthropic-ai/claude-agent-sdk`) for interacting with Claude Code. It takes a single object with two fields. The `prompt` field holds the input, either as a `string` or as an `AsyncIterable<SDKUserMessage>` for streaming mode. The `options` field is an optional configuration object of type `Options`.

```typescript
function query({
  prompt,
  options
}: {
  prompt: string | AsyncIterable<SDKUserMessage>;
  options?: Options;
}): Query;
```